Speeding up an integration with the Claude API raises two questions: how to measure the delay, and what can be done to shorten it. Claude Platform answers both in one place, which explains latency measurement and lists the ways to bring latency down. The page is called Reduce Latency, and it can be fetched from `https://platform.claude.com/docs/en/test-and-evaluate/strengthen-guardrails/reduce-latency.md`.